**Which revocation failures to retry in Claude Platform OAuth**

Some revocation replies in the Claude Platform OAuth beta have a non-JSON body, or JSON whose `error` is an object, so only the status guides you. Backoff suits a run of failed requests from your IP address, reported as `429`, and a processing failure at `auth.claude.com`, reported as `500`; a recurring `500` goes to support or your account team. An overlong parameter needs fixing instead of resending, and it yields `400`. An endpoint that Anthropic has disabled calls for contacting support without retrying, and its status is `501`.